**If I put `Read`, `Edit`, and `Write` in `--allowedTools`, can Claude Code touch any file at all without asking?**

Not every file. The `--allowedTools` flag names tools that Claude may use without a permission prompt, and listing these three in a non-interactive `claude -p` run lets Claude read, edit, and create files without asking:

```bash
claude -p "Fix the bug in auth.py" --allowedTools "Read,Edit,Write"
```

Exceptions remain even with all three listed. They include writes to protected paths and reads from network paths. If your script depends on writing to a protected path or reading from a network path, don't count on these `--allowedTools` entries to approve those calls.